**How to look up a service account's membership from the command line (Claude API, beta organization API)**

The Get Service Account Workspace Member endpoint returns a service account's membership in a workspace. These steps call it with curl.

1. Obtain the right credential. The endpoint needs an OAuth access token carrying the `org:admin` scope. One way to get it is to log in with:

```bash
ant auth login --scope org:admin
```

A workload identity federation rule is the other route to such a token. An Admin API key will not work, because this endpoint does not accept Admin API keys.

2. Set the shell variables `WORKSPACE_ID` and `SERVICE_ACCOUNT_ID` to the workspace and service account you want to inspect.

3. Send the request:

```bash
curl https://api.anthropic.com/v1/organizations/workspaces/$WORKSPACE_ID/service_accounts/$SERVICE_ACCOUNT_ID \
    -H 'anthropic-version: 2026-10-21' \
    -H "Authorization: Bearer $ANTHROPIC_API_KEY"
```

The variable name `ANTHROPIC_API_KEY` can mislead. Whatever it is called, the value sent after `Bearer` has to be the `org:admin` OAuth access token from step 1.

4. Decide whether you need the optional headers. Two exist for this endpoint. `anthropic-version` takes a string, and the command above sets it to `2026-10-21`. `anthropic-beta` takes an array of AnthropicBeta values, and the command above omits it. Neither header is mandatory.